`ZoomMtg.i18n.load(lang)`, `ZoomMtg.i18n.reload(lang)` and `ZoomMtg.reRender({ lang })` are the three calls, made in that order, that the Zoom Meeting SDK Web skill uses to switch the interface language at runtime. The skill, part of the partner-built Zoom plugin in Anthropic's knowledge-work-plugins repository, runs them in a `change` listener on a language selector, where `lang` is the selected value.

```javascript
document.getElementById('language').addEventListener('change', (e) => {
  const lang = e.target.value;
  ZoomMtg.i18n.load(lang);
  ZoomMtg.i18n.reload(lang);
  ZoomMtg.reRender({ lang });
});
```